A brewery's production assistant does three kinds of work: it edits batch spreadsheets, queries a supplier's MCP server, and calls the brewery's own function for tank temperatures. The activity log shows the first kind only, and temperature calls go unanswered.

Claude Managed Agents (beta) gives each kind of tool its own pair of events. Prebuilt agent tools, which include bash and file operations, produce `agent.tool_use` followed by `agent.tool_result`. Tools on an MCP server produce `agent.mcp_tool_use` and `agent.mcp_tool_result`. The log has to subscribe to both pairs.

Custom tools, the ones the developer supplies, split the pair between the two sides. The agent emits `agent.custom_tool_use`, and if the call is allowed, the brewery's code responds with a `user.custom_tool_result` event holding the tank reading.